**Configuring the Google Cloud client without touching code**

Deployment settings for Claude Models on Google Cloud (Anthropic managed) can live entirely in the environment, provided the code passes nothing that competes, because constructor values take priority. The beta SDK client reads the project ID and workspace ID from these two variables:

```bash
export ANTHROPIC_GOOGLE_CLOUD_PROJECT="my-project-id"
export ANTHROPIC_GOOGLE_CLOUD_WORKSPACE_ID="wrkspc_01AbCdEf23GhIj"
```

The remaining two settings, location and base URL, come from `ANTHROPIC_GOOGLE_CLOUD_LOCATION` and `ANTHROPIC_GOOGLE_CLOUD_BASE_URL`.